Where should the investigation of a Claude-powered app begin: with the cases it gets wrong, with its spending, or with its delays? Reading failed eval cases and changing the codebase in response is how `/claude-api hillclimb` works. Looking first at what consumes the money is the approach of `/claude-api cost-optimize`. Looking first at what consumes the time belongs to `/claude-api latency-optimize`. The starting point, failures versus money or time, is what sets the two optimize workflows apart from hill-climbing.